**Has Anthropic written anything to help law firms plan a Claude rollout?**

Yes. On May 15, 2026, Anthropic published an article titled "Deploying Claude across the legal industry." The article introduced a practical deployment guide that Anthropic put together for leaders in the legal industry, with the stated aim of helping them chart their rollout of Claude. Anthropic framed the article as an account of how legal professionals are using Claude to accelerate their most tedious workflows, covering when to use which product, new connectors, practice-area plugins, and a three-phase adoption roadmap. The article itself is a short overview that describes what the guide contains and links to the guide.